Searching a court-booking app for tennis clubs turns up the old model name in three kinds of places: request code, a settings file that lists available models, and plain strings whose purpose isn't obvious. Some uses aren't strings at all but typed constants from the SDK. Marisol doesn't trust a regular expression with that.

`/claude-api migrate`, from the `claude-api` Agent Skill bundled with Claude Code, sorts files before editing them. Each one is classified as a caller, a model definer or an opaque string reference. It then swaps model IDs, typed SDK constants included:

```text
Model.CLAUDE_OPUS_4_8 → Model.CLAUDE_OPUS_5_5
```

These swaps work across all the languages the skill supports: Python, TypeScript, C#, Go, Java, PHP, Ruby and cURL.